# How Claude Desktop obtains configuration from a bootstrap server

A bootstrap server is an HTTPS service, hosted by the organization, that authenticates a Claude Desktop user against the organization's identity provider and replies with that person's configuration as JSON. It splits the work of configuration into two parts.

The first part is the *trust anchor*, which the mobile device management (MDM) profile supplies. It consists of `bootstrapUrl`, optionally `bootstrapOidc` or `bootstrapHeaders`/`bootstrapHeadersHelper`, and the `bootstrapEnabled` opt-out. The second part is the server's response. Whenever a response is available it is the effective configuration, and Claude Desktop ignores MDM for every key that the server has permission to set.

The exchange happens at launch. The app authenticates and then issues this request, using either a bearer token or the request headers that the administrator configured:

```http
GET <bootstrapUrl>
Authorization: Bearer <token>
```

The server answers with a JSON object whose keys carry the ordinary managed-configuration names. Claude Desktop checks each one against the response schema, discards those it does not recognize, and applies what remains.

The result is held in memory until the time given in the response's `expiresAt`, or for 1 hour by default. Alongside this cache, a background re-check runs every `configRecheckIntervalMinutes`, which defaults to 10 minutes and accepts values from 2 to 30. The re-check is a conditional request, so the server can answer `304` when nothing has changed.

Two situations leave the app without a response: the user has not signed in yet, or the fetch fails while nothing is cached from the current session. Claude Desktop then starts in a degraded state, with no inference provider configured, and asks the user to sign in. The exception is a device that can use its own inference connection.